**Making sure Claude stays off before removing a channel**

Removing a Slack channel from Claude Tag turns Claude back on there if the channel's workspace has `enabled` set to `true`, because a removed channel inherits that value. In that case a channel where Claude must stay off should be kept. To learn the workspace's value ahead of time, a Claude Enterprise organization uses the beta Claude Tag API's List Slack Workspaces call, passing `true` for `include_inherited` (Java and PHP: `includeInherited`; C# and Go: `IncludeInherited`).